**Is "Anthropic managed" in the Claude Console the name of a storage type or a setting? I see it written two ways.**

The two spellings are related terms. **Anthropic managed** is a card in the Claude Console. Anthropic-managed storage is storage that Anthropic runs, and workspaces on that card use it.

The card is the default for the Claude models that require 30-day data retention. A workspace on Anthropic-managed storage isn't on Enterprise Frontier Safeguards (EFS, in beta), because Anthropic stores encrypted copies of that workspace's prompts and responses. EFS requires customer-owned storage, a bucket in your own cloud account.